**Got a 400 after adding another event type to `event_deltas[]` on my Managed Agents stream. Which values does it take?**

Only two: `agent.message` and `agent.thinking`. Claude Managed Agents (beta) answers any other value with a 400 error, and it does the same when a request carries more than 100 values.

The parameter opts a single stream connection in to live previews, so every connection that wants them must include it. Repeat it once per event type. With the brackets percent-encoded, asking for both types looks like this:

```text
GET /v1/sessions/{session_id}/events/stream?event_deltas%5B%5D=agent.message&event_deltas%5B%5D=agent.thinking
```

In the Python SDK, pass a list:

```python
with client.beta.sessions.events.stream(
    session.id, event_deltas=["agent.message"]
) as stream:
    for event in stream:
        print(event.type)
```